A Claude Managed Agents session on Amazon Bedrock (beta) can have an ARN of its own, which stays fixed and should not be mistaken for an IAM role's ARN. The session object reports it in `resource_arn`, where a session created without one shows null. The sandbox that runs the session's built-in tools has a separate ARN, and the session object returns that one in `environment_id`.